**Field guide: signs of an older Claude integration in inherited code**

An engineer who takes over a codebase can search for a handful of markers. Each points to an older part of Claude Platform and to a documented place to go next.

| Marker in the code | What it indicates | What to consult |
| --- | --- | --- |
| `files-api-2025-04-14` | An earlier form of the Files API | The documented migration steps from it |
| Calls to the legacy usage or cost reports | Reporting that predates the Usage and Cost Analytics API | The migration table for those reports |
| `AnthropicBedrock` or `bedrock-runtime` | The legacy Amazon Bedrock integration | Its list of unsupported features |
| A pinned API version | A dependency on one version of the Claude API | `https://platform.claude.com/docs/en/api/versioning.md`, which links a migration guide per version |

**Files.** After migrating, retest each operation of the Files API: upload, download, referencing a file in a message, and expiration via `expires_in_seconds`.

**Reporting.** The Usage and Cost Analytics API needs its beta header and the credentials documented for the organization's type and platform. Its usage and cost endpoints take dimensions and filters, and they limit date ranges and time buckets, so old queries should be checked against those limits.

**Bedrock.** A text search for `AnthropicBedrock` also matches `AnthropicBedrockMantle`, and the two must be told apart. The shorter name is the legacy client, with global and regional endpoints and some features missing. The longer name is the client for Claude in Amazon Bedrock, where model IDs carry the `anthropic.` prefix. Feature availability and regions for that platform are documented separately and should be read before any switch.